**Decision Guide: Choosing a Probe SDK Scenario in the Zoom Plugin**

Anthropic's knowledge-work-plugins GitHub repository includes a partner-built Zoom plugin for Claude, and its probe-sdk skill lists five high-level scenarios for running diagnostics with the Zoom Probe SDK. The question being asked points to the scenario.

- Whether a user is ready to join a meeting is the subject of the meeting pre-join readiness gate.
- How a video session should be configured belongs to the video session quality predictor.
- What a helpdesk should receive is covered by support/triage diagnostic capture.
- How approved browsers and devices perform is the concern of managed device certification.
- Where a fault lies during an alert is the job of incident response validation.

Two of these act on network findings in ways that are worth separating.

**Choose "Video Session Quality Predictor" when the aim is to adapt a Video SDK session.** Probe results feed the session's user experience. The app picks its default video quality and its renderer path from capability checks, and it drops to an audio-first profile if network quality turns out to be poor.

**Choose "Incident Response Validation" when an outage or performance alert is active.** Probe tests are run from the geographies that are affected. Their purpose is to separate failures on local devices from issues on the Zoom/service-zone path, and the network and protocol-specific findings determine how the incident response is routed.

The predictor adjusts settings for a session, whereas incident validation locates a problem and directs the response to it.